Subscribers to a road-trip newsletter, assembled by a PHP script, complained that the weather roundup quit after a few cities. Claude had hit its output limit, and the script sent the fragment anyway.

The beta tool runner in the Claude PHP SDK can retry such a turn. Calling `setMessagesParams()` inside the loop skips the automatic append, so the truncated message is discarded and the next iteration uses the larger budget. A ceiling of 8192 ends the retries.

```php
use Anthropic\Beta\Messages\BetaStopReason;

$runner = $client->beta->messages->toolRunner(
    maxTokens: 1024,
    messages: [
        ['role' => 'user', 'content' => 'Give a detailed weather report for every major US city.'],
    ],
    model: Model::CLAUDE_OPUS_5_6,
    tools: [$getWeather],
    maxIterations: 10,
);

foreach ($runner as $message) {
    if ($message->stopReason === BetaStopReason::MAX_TOKENS->value) {
        $current = $runner->getParams()['maxTokens'];
        if ($current >= 8192) {
            break;
        }
        $doubled = min($current * 2, 8192);
        $runner->setMessagesParams(['maxTokens' => $doubled]);
    }
}
```

The array keys are camelCase, matching the named parameters of `toolRunner()`, so the key is `maxTokens`.